A length of 45–60 minutes, universal access design and the CCSS standards framework are what a math lesson gets by default, without the teacher being asked, although CCSS gives way to a state's own framework if the conversation reveals the state. Questions are reserved for missing key information. Grade level comes first and topic second, followed by curriculum and then state, the last two only when they cannot be inferred. Claude is to infer the rest. These instructions come from `references/math.md` in Anthropic's `k12-lesson-plan-creation` skill.